**Q: My MCP tool spins up a VM and keeps lots of state on the server. I heard the multi round-trip design dropped support for tools like mine. True?**

No. MCP proposal SEP-2322 (created 2026-02-03) optimizes for ephemeral tools, which accumulate no server-side state, but it continues to support persistent tools like yours. It notes that persistent tools generally already require a persistent storage layer. The workflow differs slightly between the two kinds, and the one for persistent tools leverages Tasks. Both workflows use the same data structures, so the `InputRequests` and `InputResponses` maps that carry server requests and client responses apply to either. SEP-2322 is Final and preserved as a historical record; consult the current MCP specification for authoritative requirements.